Sessions on one of Hana's Linux containers keep dying during heavy afternoons, and she suspects the kernel is killing processes when memory runs short. She wants a warning before it happens.

The Claude Code self-hosted runner, which executes cloud sessions on your hosts in a self-hosted environment (public beta, Team and Enterprise plans), reports this on Linux from Claude Code v2.1.347. `claude_code_self_hosted_runner_memory_available_bytes` is the approximate memory left before the kernel kills processes. `claude_code_self_hosted_runner_memory_limit_bytes` is the memory limit of the runner's container or machine. Once the available figure drops below 10% of the limit, the runner logs `memory is running out`.

Hana can alert on the same threshold in Prometheus:

```
claude_code_self_hosted_runner_memory_available_bytes < 0.1 * claude_code_self_hosted_runner_memory_limit_bytes
```

When it fires, she has two remedies: lower the runner's `--capacity`, or add memory.